# Troubleshooting: Claude doesn't accept a message from an MCP App

**Symptom.** The script of an MCP App view (one rendered instance of the app's UI in Claude) calls `app.sendMessage`, and the result has `isError: true`.

**Meaning.** Treat the message as not accepted. A malformed request can produce this result, or it can make the promise reject instead, so the script has to handle both outcomes.

**What to check**

* **Blank or non-text content.** Claude refuses a blank message. It can also refuse a message that holds any block other than `text`. Confirm that every block is a `text` block with something in it.
* **Length.** The ceiling is 8,000 characters. Add up the characters in all blocks, then add one for every block after the first.
* **Whitespace runs.** More than three line breaks in a row, or more than 64 spaces or tabs in a row, can get the message refused.
* **Invisible characters.** Soft hyphens, zero-width spaces and similar characters can cause a refusal. The exception is when Claude recognizes them as part of an emoji or of a writing system, such as Persian, Hindi or Thai.
* **Pace.** Messages sent in quick succession can be refused. So can messages that follow, within a short time, one that the user declined.

**What to do in the view.** Show a status such as "Claude didn't take the request." and leave the button or other control that sends the message working, so that the user can try again. Don't add an automatic retry to the code.